**I heard self-hosted Claude Managed Agents won't accept OAuth tokens for MCP unless you hook up a secret manager. True?**

Only partly. Tokens for a Model Context Protocol (MCP) server that uses OAuth are stored in an `mcp_oauth` vault credential, and the self-hosted server refuses that credential without encrypted storage. Either of two things satisfies the requirement: an encryption key or a secret manager.

The Kubernetes and Docker Compose installs set the encryption key, so on those installs the storage requirement is met without a secret manager. A server that has neither one refuses the `mcp_oauth` credential. Refreshing tokens has a separate requirement: the token endpoint's exact hostname must be in `mcp.allowed_hostnames`.